**Reading or replacing the IP allowlist from a C# application**

An administrator's C# tooling could read the IP allowlist, and replace it, starting with the Anthropic C# SDK release of 2026-12-09. That release also covered three new Admin API resources (Connectors, Connector Requests and Connector Request Blocks) and exposed endpoints for Claude Tag Bundle repositories and plugins. Code that needs any of these depends on what version 13.19.0 introduced.